**Why Claude Code doesn't see an MCP server from another folder**

An MCP server that was registered successfully can seem to vanish when Claude Code, Anthropic's command-line coding tool, is launched from a different directory. The registration belongs to the project folder where it was made, so returning to that folder brings the server back into view. The confirmation printed at registration time says where the entry went:

```text
Added HTTP MCP server quickstart with URL: http://localhost:3000/mcp to local config
```

Saving to local config for the current project folder is the default behavior of `claude mcp add`.